An engineering manager wants Oleg, one of her staff, to take charge of a Model Context Protocol (MCP) SDK, partly so that her company's requests get priority. Oleg has held organization membership for seven months.

The role in question is Maintainer on the MCP Contributor Ladder: the steward of a named area such as an SDK, a tool, a docs area or a group. A candidate needs six or more months as a Member with sustained contributions, and leadership or ownership of something concrete. He also needs knowledge of the roadmap, the design principles and how the area is used in practice, plus completed security and governance onboarding.

Oleg meets the time minimum, though advancement stays discretionary. The manager's motive conflicts with another requirement: Maintainers act for the project over the interests of any employer.